**A four-month gap in the Claude lineup**

October 2026 marks how far the most extensive and reliable knowledge of Claude Opus 5.6 and Claude Sonnet 5.6 reaches. For Claude Fable 5.2 and Claude Haiku 5.5, that point comes four months earlier, in June 2026, which for Claude Haiku 5.5 is also when its training data ends. The specification behind these dates is the reliable knowledge cutoff.